Uploading a PDF and questioning Claude about it involves a type for the upload, a type for the document reference and a type for the text prompt, and the Anthropic Rust SDK keeps them under two paths. The Files API upload type sits directly under the crate as `anthropic::Upload`. The two block types, `DocumentBlockParam` and `ContentBlockParam`, are found in `anthropic::types::messages`.

```rust
use anthropic::Upload;
use anthropic::types::messages::{ContentBlockParam, DocumentBlockParam};

let upload = Upload::from_path("report.pdf").await?.content_type("application/pdf");
let file = client.files().upload(upload).await?;
```